**Q: I pasted a token into my MCP config and now see `Leading or trailing whitespace in: headers.Authorization`. Claude Code trims that automatically, right?**

It doesn't. Claude Code uses MCP configuration values exactly as written, so you need to edit the configuration and remove the whitespace yourself. A common cause is a token pasted with a trailing newline.

The check for hidden leading or trailing whitespace covers `command`, `url`, each `args` entry, and both the values and the key names under `env` and `headers`. The warning appears in `claude mcp list` output and in `/mcp`. It names the affected fields without echoing their values, which is why your message points to `headers.Authorization` and doesn't print the token.